# Questions and answers: approving Claude's work by keyboard and screen reader in VS Code

These answers apply to the chat panel of the Claude Code VS Code extension, which supports screen readers from version 2.1.236.

**How do I know that Claude is waiting on me?**
Your screen reader announces requests: permission prompts, Claude's questions, and plans ready for review. It also reports status changes, for example when Claude begins working, is ready for input, or queues your message. Errors, the usage-credits consent prompt, and the flagged-request prompt are announced as well.

**Will a long code block be read out in the announcement?**
No. A reply is announced once it's complete, and its code blocks are summarized as a line count. To read the conversation at your own pace, press `Tab` until focus lands on it.

**How do I get to a permission prompt?**
Run **Claude Code: Focus Last Message** from the Command Palette (extension v2.1.268 or later). It takes you to a waiting permission prompt or the newest message. For earlier turns, use heading navigation, because each prompt and its reply has a hidden heading labeled with the prompt.

**An option says "all projects". Can I change that without a mouse?**
Yes, with Claude Code v2.1.268 or later. Some permission options save your approval, and the label names where, such as "all projects" or "this session". Focus the option, then press the `Left` or `Right` arrow key.

**Can I handle a proposed edit piece by piece?**
From extension v2.1.275, when reviewing a proposed edit one change at a time, run Accept Change at Cursor to accept the change at the cursor, or Reject Change at Cursor to revert it. These commands have no keyboard shortcuts.